**Web-reading subagent: which tools, and can it leak anything?**

**Answer:** In the lead/fetcher/writer split on Claude Managed Agents (beta), a lead agent assigns tasks, a fetcher reads webpages and search results, and a writer makes changes. Give the fetcher `web_fetch` and `web_search` only, each with `allowed_domains`. In Python:

```python
tools = [
    {
        "type": "agent_toolset_20260401",
        "default_config": {"enabled": False},
        "configs": [
            {"name": "web_fetch", "enabled": True,
             "allowed_domains": ["help.example.com"]},
            {"name": "web_search", "enabled": True,
             "allowed_domains": ["help.example.com"]},
        ],
    },
]
```

Use its system prompt to specify the format of the short results that it returns. Some data can still leave: the fetcher is able to send part of what it reads to the sites on its `web_fetch` list, and to the search provider inside its queries.